A morning digest email at a solar-panel installer currently says only "security record changed" for each sign-off in the company's Claude organization. Readers keep replying to ask which setting was involved and whether this was a first-time statement.

Both answers are already in each Security posture activity (type `org_security_control_attestation_updated`) returned by the Compliance API Activity Feed:

```json
{
  "control": "directory_sync_enabled",
  "action": "attested"
}
```

The `control` field names the security control, meaning one recommended setting or practice. The `action` field reports what happened to that control's attestation, which is a person's recorded statement about the control. When `action` is `attested`, an attestation was recorded for a control that had none before. The digest line can therefore read: "First attestation recorded for `directory_sync_enabled`." Whether the control is in place is a separate matter, so the digest should also show `status`, the attestation's value.